**Everything we deploy lives in the Argo CD Application. Any exception for MCP tunnels?**

*I've run GitOps for years and keep every resource under the Application. For the Claude Enterprise MCP tunnel stack, we supply our own certificate authority (CA) through a Kubernetes Secret.*

Make an exception for that Secret and keep it out of the Application's manifests. Inside them, a prune or a cascading delete could remove it.

Two Secrets are involved, so don't confuse them. One is your CA's Secret, which is the one to leave out. The other is created by the stack's setup component, holds the certificates, and carries the Application's name. An install with your own CA also needs `setup.skip: true` in the chart values after the first sync, followed by another sync.